**Get Deployment Run on Claude Platform on AWS**

Get Deployment Run, the beta Managed Agents endpoint that returns the record of one deployment execution, is called on Claude Platform on AWS through a regional host. The curl request is signed with AWS SigV4, passes a session token in `x-amz-security-token`, and names the workspace in `anthropic-workspace-id`.

```bash
curl https://aws-external-anthropic.$AWS_REGION.api.aws/v1/deployment_runs/$DEPLOYMENT_RUN_ID \
    -H 'anthropic-version: 2026-10-21' \
    -H 'anthropic-beta: managed-agents-2026-04-01' \
    --aws-sigv4 "aws:amz:$AWS_REGION:aws-external-anthropic" \
    --user "$AWS_ACCESS_KEY_ID:$AWS_SECRET_ACCESS_KEY" \
    -H "x-amz-security-token: $AWS_SESSION_TOKEN" \
    -H "anthropic-workspace-id: $ANTHROPIC_AWS_WORKSPACE_ID"
```